**Correcting Claude Code like a colleague**

Correcting like a colleague means responding to an off-target first answer from Claude Code by simply saying what is wrong. The whole request does not need to be rephrased, as one might do with a search engine query. An example correction is: "That changes the public API; keep the signature the same." Claude then keeps everything else and adjusts only the point that was raised.